An executive assistant at a family-owned manufacturer is tidying a draft record of the audit committee's meeting. The substance looks right to the company's lawyer, but the assistant worries about loose ends: the attachments, a blank near the end, and whether the outside law firm needs a look.

The board-minutes skill in Anthropic's corporate-legal plugin includes these items in the review checklist that follows each draft:

```
□ Exhibits numbered and referenced correctly
□ Time of adjournment to fill in
□ Outside counsel reviewed? (If required by your process)
```

Exhibits are attachments such as a management presentation, financial statements or waivers of notice, and the skill labels them in order of appearance (Exhibit A, B, C). The adjournment time has to be filled in by the reviewer. Outside counsel review is conditional: it applies only if the company's own process requires it. All three are checked before circulating.